**Several projects where the app had one**

If a single project from the Claude Science app shows up in Claude as several entries, with "(older chats)" or "(more files)" following the name, its size is the reason. Going past roughly 2,000 files or 10 GB may cause a project to come over in pieces. Whether split or whole, anything added from the standalone app becomes a classic project in Claude, where you can keep working with Claude Science.